The night before a board meeting, Carla, a nonprofit's new treasurer, has to defend a revenue figure in a workbook that her predecessor built. She has been clicking into formulas and scribbling cell references on a notepad, and she keeps losing the thread between sheets.

Claude for Excel, the add-in for Pro, Max, Team, and Enterprise plans, helps with understanding complex models. Carla can ask it to trace assumptions, explain formulas, or walk through how a number was derived. Two prompts show the style:

- "Walk me through how the revenue number in cell C42 is calculated."
- "What assumptions drive the gross margin forecast?"

Answers include cell-level citations, which are references to specific cells. Clicking one navigates to the referenced cell, so Carla can check each step of the explanation against the workbook.